A Claude for Teachers organization is open to US K-12 schools and districts. Two conditions apply to the person who submits the application. They must be authorized to set up technology for the school or district, and they must apply with a school or district email address. Both requirements have to be met by the same applicant.